# Troubleshooting: Managed Agents sandboxes on GKE

These entries cover Claude Managed Agents self-hosted sandboxes installed by the `cma-sandboxes` Helm chart with `platform: gke` and the GKE Agent Sandbox add-on.

## Sandboxes get no DNS answers

Check that `gke.dns` matches how the cluster serves DNS. The values are `kubeDns` (the default), `cloudDns` for Cloud DNS for GKE, which Autopilot clusters use, and `nodeLocalCache`. On a Standard cluster, this command prints `True` when NodeLocal DNSCache is running:

```sh
gcloud container clusters describe CLUSTER --format 'value(addonsConfig.dnsCacheConfig.enabled)'
```

On a kube-dns cluster with the cache, queries that gVisor pods send to the kube-dns ClusterIP are dropped, because GKE Sandbox does not support the cache's node-level interception. Set `gke.dns: nodeLocalCache`, which sends the sandboxes to the `kube-dns-upstream` Service, and copy that Service's address into `gke.kubeDnsUpstreamIP`:

```sh
kubectl -n kube-system get svc kube-dns-upstream -o jsonpath='{.spec.clusterIP}'
```

## Helm stops after the DNS change

The chart rejects `nodeLocalCache` when `gke.kubeDnsUpstreamIP` is missing. It also rejects GKE-only settings when `platform` is anything other than `gke`: `gke.dns: cloudDns` or `nodeLocalCache`, a named `gke.sandboxAPIVersion`, and `egress.mode: fqdnGke`.

## The warm pool shows no ready pods

This is expected. A warm pool is a set of pods kept ready ahead of sessions, and the default of 2 applies to the upstream Agent Sandbox controller only. The GKE add-on leaves the pool empty and creates a session's sandbox when its first work item comes in. Creation to running pod took around eight seconds on a GKE Sandbox node with the image already pulled. Raising `sandbox.warmPoolSize` is no remedy, because Helm refuses any value above 0 on `gke`.